The shape of a search answer can follow the kind of question. Someone seeking a specific item (a "find" query) gets it with a direct reference, plus related items under "Also found". An exploratory question such as "what do we know about X" gets a combined summary, counts per connected tool under "Found across", and "Key sources". A factual or decision question gets a direct answer and a Sources list. All three formats, meant to give a synthesized answer in place of raw results, are prescribed to Claude by the `search` skill of Anthropic's enterprise-search plugin.